**Q: I'm seeing `502` in `error.type` on some Anthropic SDK spans and `rate_limit_error` on others. Why the mix, and what else can show up?**

On an Anthropic SDK OpenTelemetry span for a request, the string attribute `error.type` depends on how the call failed:

- Normally it's the failed call's error type, for example `rate_limit_error`.
- When the error response has no error type, it's the HTTP status code, for example `502`.
- When the call failed in the SDK, it's `connection_error`, `client_timeout_error`, or `client_error`.
- When the server ended a Messages API stream early, it's `api_error`.

Your `502` spans therefore got an error response that carried no error type. Alerts on this attribute should allow for status codes as well as names.